Prompt caching inside a Claude Batch API job is best effort. Requests in a batch run concurrently, so a shared prefix marked with a cache breakpoint may be read by later requests or may be written again. The Claude Cookbook guide "Cost Optimization on the Claude API" (August 2026) saw both outcomes with Sonnet at medium effort on ten claims: $0.0060 per task in the trial that read the prefix, and $0.0194 per task in the trial where most requests rewrote it.